**Is the Anthropic SDK required for trace linking in .NET?**

*A teammate says that Claude API spans can only join our OpenTelemetry traces if we switch to the Anthropic C# SDK. We build our own HTTP requests and would rather keep doing so. Is that right?*

No. When you call the Claude API from C# over raw HTTP or through another client, you connect the API spans yourself by injecting the active span's trace context into the request headers:

```csharp
new TraceContextPropagator().Inject(
    new PropagationContext(Activity.Current?.Context ?? default, Baggage.Current),
    request,
    (carrier, key, value) => carrier.Headers.Add(key, value));
```

`Activity.Current` is the active span, `request` is your outgoing request, and the lambda adds each key and value as a header. `TraceContextPropagator` and `PropagationContext` come from `OpenTelemetry.Context.Propagation`, and `Activity` comes from `System.Diagnostics`.